Years of saved coaching sessions sit in the database of a novel-writing app. They were produced on Claude Sonnet 4.6 under the founder's original account. The team has since opened a second account, and to save tokens it plans to resume old sessions there on Claude Sonnet 5.6 with only the last few messages.

Both parts of that plan go against the migration steps for Messages API code. When a conversation changes models, the code sends the full history, whichever model it started on. Stored conversations are also replayed through the account that produced them, so the old sessions resume on the original account with every turn included.

The account step applies to migrations from Claude Sonnet 5, 4.6, 4.5, 4 or Claude Haiku 4.5. It isn't listed for Claude Sonnet 5.5 or Claude Haiku 5.5.